**How do we buy Netlify Enterprise, and does our Anthropic commitment count toward it?**

Netlify Enterprise is available through the Claude Marketplace, where it is listed as a deployment platform "Powered by Claude". On the second point the answer is yes: an organization that has an existing Anthropic commitment can apply that commitment to Netlify Enterprise. The listing's wording is "If you have an existing Anthropic commitment, you can apply it here", so the option depends on a commitment already being in place. The listing also invites organizations to contact the team to find the right path for them.